**If I'm using a Claude message thread, prompt caching happens automatically, doesn't it?**

You have to ask for it. Message threads (beta, Messages API) let later turns send only new messages, and that works with or without caching. The optional top-level `cache_control` field requests prompt caching on each turn. With the Python SDK's thread helper:

```python
client = anthropic.Anthropic()

thread = client.beta.messages.thread(
    model="claude-opus-5-6",
    max_tokens=1024,
    cache_control={"type": "ephemeral"},
    system="You are a support agent for Acme. Keep replies short.",
)
```

If you omit `cache_control`, nothing is cached unless you place cache breakpoints yourself. With it, caching begins only once the full conversation plus `system` and `tools` reaches the minimum cacheable length.